One of the three building blocks that a Model Context Protocol (MCP) server provides is controlled by the language model itself, not by the user or the application. The server exposes functions to the model, which gives the model a way to take actions. In the 2026-07-28 MCP specification, this model-controlled primitive goes by the name Tools.